**Q: My MCP server needs the user's API key. It's just a string, so popping up an elicitation form for it should be fine, right?**

It isn't allowed. The MCP spec requires that servers must not request passwords, API keys or tokens via elicitation, the mechanism that shows users a form in the middle of a tool call. The `build-mcp-server` skill in Anthropic's `mcp-server-dev` plugin states this as a "MUST NOT" and names where such secrets belong instead of runtime forms. One route is OAuth. The other applies to MCPB bundles, which package a local stdio server with its runtime: there the secret goes through `user_config` with `sensitive: true`.